**Q: Code review comment said "is this an alias or a pinned snapshot?" about our Claude model string. No idea what either means. What should I read?**

Open "Model IDs and versioning" in the Claude Platform docs: https://platform.claude.com/docs/en/about-claude/models/model-ids-and-versions. It explains how model IDs, aliases, and pinned snapshots work, which covers both of your reviewer's terms. A model ID is the string that identifies a model, such as `claude-sonnet-5` for Claude Sonnet 5 on the Claude API. Note which platform you're calling before you reply to the comment, because the ID can differ: the same model is `anthropic.claude-sonnet-5` on Amazon Bedrock and `global.anthropic.claude-sonnet-5` on Amazon Bedrock (bedrock-runtime).